**Q: I'm always curious about the "why" behind these big rollouts. What problem was Jamf trying to solve when it started its AI program with Claude?**

A: According to Anthropic's case study, skilled Jamf employees were spending significant hours on documentation, communications drafting, information synthesis and policy navigation. The work was necessary, but it left less time for analytical depth and creative judgment. Jamf's leadership wanted a deliberate, governed program from day one rather than adoption that happened organically and inconsistently across departments. Melissa Dunham, Senior Director of Information Technology at Jamf, said the program was built around one central question: "What would our employees work on if the routine took care of itself?"